**My plan is to keep Zoom signing out of the Unreal client and use local config values only while developing. Does that match the guidance?**

It does. The Unreal Meeting SDK environment variables reference in the partner-built Zoom plugin for Claude (anthropics/knowledge-work-plugins) gives that advice in its notes. It says to keep signing logic outside the Unreal client, to treat local config values as development-only, and to avoid committing secrets.

The advice fits how the reference describes the credentials: `ZOOM_SDK_SECRET` is the server-side signing secret, paired with `ZOOM_SDK_KEY` as the SDK signing identity. The one item that your plan doesn't mention is commits, so make sure secrets in your local config are never committed.